**Q: Quick check on StockPilot's reorder-policy skill: stock exactly equal to the reorder point means no reorder?**

Correct. The first decision rule of the reorder-policy skill, from the StockPilot workshop in Anthropic's `anthropics/cwc-workshops` repository, is to reorder only if `on_hand < reorder_point`. Here `on_hand` is the SKU's current stock and `reorder_point` is the threshold listed in `/mnt/user/data/products.csv`. When `on_hand ≥ reorder_point`, which includes the equal case, the skill tells Claude that the answer is "no reorder needed" and to stop there. The skill's worked example shows the other branch: SKU-0057 has `on_hand = 38` and `reorder_point = 120`, so 38 < 120 triggers a reorder.